Two chores are waiting for Tomasz, who volunteers for a neighborhood bike repair club with a tinydot site. The club needs a fresh page announcing its spring workshop, and the opening hours on the current contact page are wrong.

The Tinydot plugin in the Claude marketplace gives each chore its own slash command, and the choice depends on whether the page exists yet. The `/draft` command creates a new page in a tinydot site, so it fits the workshop announcement, which has not been written. The `/edit` command edits an existing page in a tinydot site, so it fits the contact page with the wrong hours. If the workshop date changes after the announcement has been created, that page then exists too, and Tomasz would turn to `/edit` for the correction.